**A teammate says rejected Compliance API calls are free, so a misconfigured key can't hurt our request budget. True?**

That holds only for some rejections. The Compliance API has a shared limit of 600 requests per minute per parent organization. A request that fails authentication is turned away before the rate limiter and costs nothing. That covers a missing key, an unrecognized key, and a Claude API key sent where a Compliance Access Key or Admin API key is required.

A valid key without the endpoint's required scope is different: the request spends one quota unit, and then you get the 403. The one exception is the Security posture endpoint, which checks scope ahead of the rate limit, so its scope 403 uses no quota.